**Q: When Claude Code's retries after an unknown gateway error succeed, does the rest of the conversation still include the old thinking?**

That depends on which retry got through. After a `400` or `422` with an error body it doesn't recognize, on a request carrying `thinking` or `redacted_thinking` blocks from earlier turns, Claude Code can retry first with the same body and then with those blocks removed.

If your LLM gateway accepts the first, unchanged retry, later requests still carry the blocks, and you have nothing to fix. If it rejects the first and accepts the second, later requests omit the blocks too. That second outcome needs action only when your gateway rewrites the upstream provider's error bodies: forward them unmodified, or add `capability_rejected: thinking_signature` when the upstream rejects a thinking signature.